The workaround check is a search that builders of non-promptable Claude offerings carry out on their own products. A non-promptable offering relies on limits that the product enforces over what end customers send or see, so the builder looks for any other way to reach Claude that skips those limits. Finding such a route matters for classification, because the offering might still be promptable. Anthropic illustrates this with a product whose web app applies a limit while its API does not.